**Am I right that ASAPP no longer needed its redaction pipeline once it started using Claude through Amazon Bedrock?**

Yes. Anthropic's case study on ASAPP, a company that builds AI for contact centers, says it eliminated the need for a sensitive data redaction pipeline by using Claude in Amazon Bedrock. That pipeline was the set of processes ASAPP ran with its initial AI provider: it identified and removed sensitive information before requests crossed the public internet, then put the information back into responses. ASAPP went looking for a more secure solution, and that search led it to Claude in Amazon Bedrock. There, according to ASAPP's VP of AI Engineering Nirmal Mukhi, its requests never traverse the public internet and are encrypted end-to-end.